Kofi wrote a Python bot that lets Claude look up stock levels in his shop's database. He keeps a hand-written loop that reads each tool request, calls the right function and sends the result back. Now he wants to add a tool that runs on the server side as well, and the loop is getting tangled.

The Anthropic Python SDK has helpers for running tools. It added these tool running helpers in version 0.68.0, released on 2025-09-17. Its tool runner gained support for server-side tools later, in version 0.76.0, released on 2026-01-13. Any release from 0.68.0 through 0.75.0 has the helpers but predates the server-side support, so Kofi's mix of his own functions and a server-side tool needs at least 0.76.0.